Spotting a truncated turn and resending it are separate lines of Java in the Claude API's beta tool runner. Detection unwraps the stop reason and compares it with a constant:

```java
boolean truncated = BetaStopReason.MAX_TOKENS.equals(message.stopReason().orElse(null));
```

Resending derives fresh parameters from the existing ones, where `doubled` is the larger token limit:

```java
runner.setNextParams(runner.params().toBuilder().maxTokens(doubled).build());
```

Once that second line has run inside the loop, the just-yielded message is left out of the history, and the following iteration transmits exactly what was handed to `setNextParams()`.